"How does Claude actually get to see our app?" a team lead asks before approving a new tool for her Laravel developers. She wants to know what runs and what access it gives.

For the Laravel Boost plugin in the Claude marketplace, the answer is one command. The plugin runs as an MCP server via:

```
php artisan boost:mcp
```

The listing states that running this way gives Claude direct access to the Laravel application's structure and capabilities. The command is an Artisan command, which matches how Laravel Boost integrates with a project in general, namely through Artisan commands. So the team lead can tell her developers that `php artisan boost:mcp` is what runs the MCP server, and that this server is the route by which Claude reaches their application's structure.